Contractor data in a Gusto account is addressed by tool names at three levels: the contractors, their payments, and payment groups. The tools named for a single item are `get_contractor`, `get_contractor_payment` and `get_contractor_payment_group`. Their counterparts for lists are `list_contractors`, `list_contractor_payments` and `list_contractor_payment_groups`. Claude gains these six tools through Gusto, a plugin listed in the Claude marketplace for querying and analyzing payroll and people data.